**Our plugin syncs from a repo. Can I upload a hotfix version by API anyway?**

*We need a quick fix out to our Claude Enterprise members, and I thought any org plugin would accept an upload.*

A synchronized Plugin doesn't take uploads. In the Claude Plugins API, Create Plugin Version (`POST /v1/organizations/plugins/{plugin_id}/versions`) works only for a Plugin that lives in a `manual` marketplace. A Plugin synchronized from a repository gets its versions from the repository, so your hotfix belongs there. When automating releases across a mix of Plugins, split them by that rule: upload files for the ones in a `manual` marketplace, and change the repository for the synchronized ones.